The night supervisor's crew starts at 23:00 and finishes the next morning, and she wants their output counted on the right date. The `onboarding` skill of the Claude for Manufacturing plugin tells Claude never to assume that the production day turns over at midnight. The production-day boundary is asked as its own direct question, in the plant's terms: *"Your 23:00 shift runs past midnight. Does its output belong to the day it started or the day it ended, and when does your production day begin?"* Export files that show a 23:00 shift are the cue. Claude is to ask whether or not the answer looks obvious, because a wrong boundary moves a whole shift of output to the wrong day on every report that follows.